# Decision guide: DocuSign requests in the contract-review skill

This guide follows `docusign-fetch.md`, a reference file of the contract-review skill in Anthropic's Small Business plugin (GitHub repository anthropics/knowledge-work-plugins). The file covers how Claude fetches contracts from DocuSign, where a document out for signature sits in an envelope.

**Is DocuSign connected, and can the envelope be found?**
If so, Claude is to pull envelopes awaiting signature through the DocuSign MCP connector, so that their contracts can be reviewed.

**Is DocuSign not connected?**
The file supplies a fallback message:

```
"DocuSign isn't connected — paste the contract text or attach the file directly."
```

**Is the envelope not found?**
The same message applies. It is prescribed for both conditions, even though its wording mentions only the connection. In either case the owner has two ways to supply the contract: pasting its text or attaching the file.

**Would the next action move the envelope forward in the signing process?**
Claude must not take it. The instructions name `triggerWorkflow` and extend the ban to any action with that effect.

**Would the next action modify the document?**
Calling `updateEnvelope` to change it is prohibited.

**Would the next action create a new envelope?**
The `createEnvelope` tool is never to be called, because the skill is review-only.